Her draft says only that "the study team" can see trial records, and a clinical operations lead suspects that others belong on the list. She compares it against Section 10.1.3, Confidentiality and Privacy, in the FDA protocol template that comes with the clinical-trial-protocol skill in Anthropic's anthropics/healthcare repository.

The template asks authors to describe who would have access to records, including:

- the investigator and other study staff
- the clinical monitor
- funding institutions
- representatives of the NIH Institute or Center (IC)
- the IND/IDE sponsor, meaning the sponsor under the Investigational New Drug or Investigational Device Exemption application
- representatives from the Institutional Review Board (IRB)
- regulatory agencies
- representatives of the pharmaceutical company supplying the product to be tested

It also suggests stating who has access to records, data and samples, and considering whether monitors or auditors outside of the study investigators will need access.